A token provider is code passed to the Anthropic SDK that fetches a fresh JWT-SVID, the SPIFFE identity token, from the SPIRE Agent socket. The SDK invokes it ahead of every token exchange, which means the SVID a workload presents for Claude API access is never an expired one. All SDK languages other than Java accept a provider. Mature SPIFFE Workload API clients to build one on exist for Python (py-spiffe) and Go (go-spiffe).